A head of product wants his company to deliver much faster with coding agents, but he fears that an aggressive target will make people hide their struggles. How can he set the goal without scaring anyone?

In an "Office Hours with Boris Cherny" conversation, DoorDash co-founder Andy Fang explained his own version. His challenge to the team was to "try to get projects done in 3 to 5x less time." At the time of the conversation, DoorDash was handpicking a couple of teams to dive deep on that charter and seeing what they came up with.

Fang framed it as a stretch goal pursued in a blameless way: the teams would see whether they could hit it. The purpose was to maximize effort and also learnings about what was causing friction and which hurdles the teams were facing.